**Key trouble or database trouble?**

Before a hackathon, a developer sets up a local server for a trivia-question generator and gets `not_ready` back when asking whether it is healthy. The status alone doesn't say what to repair.

The readiness check of self-hosted Claude Managed Agents lists individual checks in its answer. Find the one whose state is `failed`.

If it is `upstream`, the Claude API rejected the Claude API key. On the development Docker Compose stack, correct `ANTHROPIC_API_KEY` in `.env` and run `docker compose up -d` again in the terminal kept for Compose. Run `unset ANTHROPIC_API_KEY` first if the shell also sets that variable, because Compose uses the shell's value.

If it is `database`, either the database rejected the server's login, perhaps over a wrong password, or an open connection to the database broke. The server log tells which:

```bash
docker compose logs -f cma-server
```